The Claude Startup Stack is the source of partner offers for members of Claude Startups. Anthropic's Claude changelog described it as new on October 6, 2026, when the program's member benefits were expanded. Members can get up to $45,000 in discounts and credits from the partners in the Stack. That figure is a maximum, and it covers discounts and credits together.